**Converters in the Anthropic Ruby SDK and unrecognized data**

The converters that turn API responses into Ruby models in the `anthropic` gem never raise on enum values, block types or fields the installed version doesn't model. An unknown enum member arrives as the raw String. An unknown `type` inside a union of models is coerced, best-effort, into the nearest known variant class; its `#type` is then that raw String, and unknown fields remain reachable through `#to_h`. Only wholly unmatched values stay Hashes. As a result, a class match can receive unknown data, and code that cares checks `type` or the generated constants.